**Worked example: alerting two mailboxes from self-hosted Claude Managed Agents**

A team runs self-hosted Claude Managed Agents on Docker Compose. They want risk detection, which emails about new high-risk sessions and paused agents, to reach both a shared mailbox and an on-call mailbox. Their SMTP server needs no sign-in.

They begin with the addresses. Both mailboxes go in `mail.recipients` (`CMA_MAIL__RECIPIENTS`), a required list whose members all receive every alert and can see one another. Each entry is a bare address, because display names aren't allowed. The sender, `mail.from` (`CMA_MAIL__FROM`), is also required and is likewise written without a display name.

Next comes `mail.host` (`CMA_MAIL__HOST`). The team usually calls the mail server `smtp`, but a Docker Compose deployment calls for the full hostname, so they write `smtp.example.com`.

Last is the link in the alerts, taken from `console.url` (`CMA_CONSOLE__URL`). People open the console at `cma.example.com`, which is neither `localhost` nor a loopback address, so plain `http` would not work. They use `https` and add no path after the hostname.

```yaml
mail:
  host: smtp.example.com
  from: cma-server@example.com
  recipients:
    - alerts@example.com
    - oncall@example.com
console:
  url: https://cma.example.com
```

Three of the seven email settings go unused here: `mail.port` (`CMA_MAIL__PORT`), `mail.username` (`CMA_MAIL__USERNAME`) and `mail.password` (`CMA_MAIL__PASSWORD`). After a restart, the team looks for `risk detection digest email: on` in the startup log to confirm that the settings are in use.